A new billing clerk enters "E11.3" on a draft claim because it appears in the code list and looks specific enough. Her trainer flags it without explaining why. Claude's ICD-10 connector can show the reason. In the code sets it serves, category header codes such as "E11" or "E11.3" are only organizational groupings and are not valid for billing; only fully specified codes with maximum detail are HIPAA-compliant. Length alone does not settle the matter for diagnoses, because ICD-10-CM codes run from 3 to 7 alphanumeric characters. ICD-10-PCS inpatient procedure codes always have exactly 7. She can ask Claude to validate E11.3, which the `validate_code` tool handles by distinguishing billable codes from headers, and then request the E11 hierarchy to find the fully specified code.